**`include_archived` on Bedrock List Sessions**

`include_archived` is an optional boolean query parameter of the beta List Sessions endpoint for Managed Agents on Amazon Bedrock (`GET /anthropic/v1/sessions`). Its default is false, which keeps archived sessions out of the results. Setting it to true adds them to the list. Every returned session has an `archived_at` field holding the date-time at which the session was archived, or null when it has not been archived.

```http
GET /anthropic/v1/sessions?include_archived=true
```